At a small game studio, Noor handles both the books and the build scripts. At month end she retypes Claude consumption and spending numbers into her ledger, and she would like Python to fetch both sets for her organization.

The Anthropic Python SDK has a beta analytics resource for each, named `usage` and `cost`:

```python
usage = client.beta.organization.analytics.usage.list(**params)
cost = client.beta.organization.analytics.cost.list(**params)
```

`client` is the SDK client, and `params` holds the request parameters. The usage call is a GET to /v1/organizations/analytics/usage and produces `SyncReportPageCursor[BetaAnalyticsUsageItem]`. The cost call is a GET to /v1/organizations/analytics/cost and produces `SyncReportPageCursor[BetaAnalyticsCostItem]`.

Both results are wrapped in `SyncReportPageCursor`, the page type used by the usage and cost analytics methods. Noor should keep these two apart from `usage_report` and `cost_report`, which are different resources with different item types.